Voyage AI by MongoDB, the embeddings provider covered in Anthropic's guidance, makes embedding models and rerankers. Its embedding models include general-purpose, multimodal, contextualized, and domain-specific ones. The method you call depends on the family: `embed()` serves text models, `multimodal_embed()` serves multimodal models, `contextualized_embed()` serves contextualized chunk models, and `rerank()` serves rerankers. A text model call with the `voyageai` Python package looks like this:

```python
import voyageai

vo = voyageai.Client()
texts = ["Sample text 1", "Sample text 2"]
result = vo.embed(texts, model="voyage-4", input_type="document")
```